The Cyber Verification Program is an Anthropic program that can be used alongside Enterprise Frontier Safeguards (EFS), the beta feature on Claude Models on Google Cloud (Anthropic managed). Some other Anthropic access programs can't be combined with EFS. For that reason, tell your Anthropic account team or Anthropic support which programs each of your organizations uses.